Expense, approval and card work on company spend in Claude has a group of named tools behind it. The expense names are `create_expense`, `get_expense`, `get_expense_report`, `get_expense_category` and `confirm_expense_subscription`. For approval and review there are `get_expense_approval_status`, `approve_or_return`, `complete_expense_review` and `add_comment`. The card names are `create_card_request`, `get_card_request` and `get_card`. All of them appear in the tool list of the Payhawk plugin in the Claude marketplace.